A backend developer named Tomasz opens Claude Desktop on 3P shortly after his company rolled out a new configuration and finds that a session he had pinned months ago is missing. The cause is `codeSessionRetentionDays`, the "Code retention period" key (since version 1.52386.0, third-party mode only), which deletes Code sessions after a set number of idle days.

Three behaviours explain what he saw. Deletion can begin soon after the app receives the period, so sessions that were already old may vanish quickly. Pinning offers no protection, because pinned sessions are deleted like any other. A worktree with no changes is removed together with its Git-ignored files, so anything Git ignores in there goes too.

To keep a session he cares about, Tomasz should open it before the period runs out, since opening a session counts as use.